An exam-prep company wants each subject's question bank, around 200k tokens, to arrive as a single response. The engineer picks the newest Sonnet and assumes that it allows the longest replies of any Sonnet.

Claude Sonnet 5.6 has a stated max output of 128K tokens, which is the synchronous Messages API limit. A higher ceiling of 300k output tokens exists as a beta on the Message Batches API, enabled with this beta header:

```text
output-300k-2026-03-24
```

Claude Sonnet 5.6 isn't among the models listed for it. The supported models are Claude Opus 5.5, Opus 5, Opus 4.8, Opus 4.7, and Opus 4.6; Claude Sonnet 5.5, Sonnet 5, and Sonnet 4.6; and Claude Haiku 5.5.

The engineer has two options. He can generate a whole bank as a batch request on a listed model such as Claude Sonnet 5.5 with the header, or he can stay on Claude Sonnet 5.6 and request each bank in parts of 128K tokens or fewer.